Felix, a freelance web developer, got into the habit of telling Claude Code to delegate everything, including a one-line CSS fix and a form layout he keeps adjusting. The small jobs now feel slower than before.

These tasks belong in the main conversation rather than in a subagent, a helper that works in a separate context. The main conversation is the better choice in four cases:

* The task needs frequent back-and-forth or iterative refinement.
* Several phases, such as planning, implementation, and testing, share significant context.
* The change is quick and targeted.
* Latency matters.

A subagent that isn't a fork of the conversation starts fresh and may need time to gather context, which accounts for Felix's delay. He can ask Claude directly for the CSS fix and refine the layout turn by turn in the same conversation.